**I signed up for too many Claude Academy courses. If I drop one, do I lose the lessons I've already done?**

No, dropping a course doesn't erase your work. Open the course's page on Claude Academy, Anthropic's learning site at academy.claude.com, and choose "Withdraw from course". The course then disappears from your enrolled list, which tidies things up, but Academy keeps your progress in it. Should you enroll in that same course again later, you pick up where you left off rather than starting from the first lesson.